A new employee at a logistics firm tries to approve a route-planning app that the firm already uses. The developer sees `user_profile_already_linked` with a description starting `This user profile already has an active connection`, and is tempted to unlink the profile and start over.

In Claude Platform OAuth linked billing (beta, Claude API), unlinking stops billing that profile's customer. The employee might simply be signed in to an account that can't approve for the linked organization. The developer should first ask the firm whether it wants to move to another Claude organization.

If the firm wants to stay, the connection between its organization and the profile is kept. Should an approval still be needed, someone with the Admin or Billing role in the linked organization approves with the same profile. If the firm wants to move, the developer follows the procedure for moving a customer to another organization.